Claude Opus 5.5 analyzed a proposed merger between two fictional HR software companies in an internal Anthropic test of financial analysis. The model built a financial model in Excel and then turned it into an executive presentation on whether the deal made sense at its price. Anthropic reported that Opus 5.5 finished in 63 minutes, compared with 93 minutes for Claude Opus 5 on the same task. It did so at half the cost, with a more thorough model and an easier-to-read presentation.